Each kind of study goal supplies its own target date in Anthropic's claude-for-legal Law Student plugin. A general semester cadence of outlining, reading and drilling across all classes is anchored to the date the term ends. One law school exam or a set of finals requires the class, the date and the format. Bar prep relies on the bar date saved in the practice profile, which is confirmed with the student, or requested when it is missing. Choosing among these three is the first step of the `study-plan` skill.